Students in grades 6–8 can see how their thinking shifted during a science lesson if they commit to an explanation at the start. They write a short one after meeting a specific, complex observable event that is tied to the unit's driving question and storyline, before any investigating. At the close they set it beside their revised explanation and identify what changed and which evidence caused it. The science reference of `k12-lesson-plan-creation`, in Anthropic's k12-teacher-skills repository, places these steps in its Launch Phenomenon and Formative Check phases.